**Is there a Claude plugin for looking at the property market in Spain?**

Yes. Fragua Data Spain is a plugin listed in the Claude marketplace, and its listing describes it as "Spanish real estate insights from Fragua by Atlas Real Estate Analytics." The insights come from Fragua, whose provider is Atlas Real Estate Analytics, and they concern real estate in Spain. The marketplace page for the plugin has an "Add to Claude" link. Inside the package are a connector, also named Fragua Data Spain, and two skills called fragua-data-spain-governance and get-started.